A policy researcher has a folder of plain reports. Each is a PDF of continuous paragraphs in one column, with nothing scanned and no graphics. He asks whether documents this simple need heavy parsing at all.

The makers of LlamaParse also offer LiteParse, their open-source parser. The LlamaParse listing in the Claude marketplace says LiteParse works well for text-heavy PDFs with straightforward single-column layouts and no tables, charts, or scanned pages to interpret. His reports meet each of those conditions.

The LlamaParse plugin for Claude includes a tool named `parseWithLiteParse`. A report with a chart, a table, or a scanned page falls outside the conditions given for LiteParse, and the listing names such documents among those where LlamaParse itself is especially helpful. The plugin requires a LlamaParse account.